**Server denials under `auto` cannot be reversed by the client**

A client has no way to approve a tool call that the server already denied in a Claude Managed Agents session. Under the `auto` policy, where the server evaluates each call, such a denial stands. Trying to confirm it anyway produces a 400 error, as does confirming any event that has an `evaluated_permission` other than `ask`. Check that field on the tool-use event before sending a `user.tool_confirmation` to the beta Managed Agents API.